Trying another model, or granting an additional tool, for just one run of a Claude Managed Agents agent doesn't require versioning the agent. The beta Managed Agents API lets the session create request carry the changed settings itself, scoped to the session it creates. To do this, pass `agent` as an object and set its `type` to `"agent_with_overrides"`, the overrides form.